A review of hundreds of documents is too large for one conversation. In Claude Managed Agents, an agent can take on such a task by writing a program, called a workflow, that runs other agents, collects what each one returns and combines the results. Executing that program once is a workflow run. The feature behind this is named dynamic workflows. Whichever model a developer picks, it is a beta feature, since it is in beta on every model.